**Decision guide: a separate clinical monitoring plan, or everything in the protocol?**

A writer using the NIH/FDA Phase 2 and 3 protocol template in the clinical-trial-protocol skill (Anthropic's healthcare GitHub repository) reaches a choice at Section 10.1.7, Clinical Monitoring: whether the trial has a separate clinical monitoring plan (CMP).

**On either path.** Section 10.1.7 should generally describe who monitors the trial, the type, frequency and extent of monitoring, the recipients of monitoring reports, and whether independent audits of the monitoring will be conducted.

**If a separate CMP is used.** The protocol may refer to it. The CMP itself should describe in detail who will conduct the monitoring, how often, at what level of detail, and how reports are distributed. The matching example text includes the line "<Insert text> will be provided copies of monitoring reports within <x> days of visit." Its audit sentence reads: "Independent audits <will/will not> be conducted by <insert text> to ensure monitoring practices are performed consistently across all participating sites and that monitors are following the CMP."

**If no separate CMP is used.** All of the details that a CMP would have carried must be written into Section 10.1.7 of the protocol. The template supplies a second, alternative example text for this case. Its audit sentence is shorter: "Independent audits <will/will not> be conducted by <insert text> to ensure monitoring practices are performed consistently across all participating sites." The check that monitors follow the CMP appears only in the version for trials that have one.

**The governing standard.** Section 10.1.8, Quality Assurance and Quality Control, adds that regular monitoring and an independent audit, if one is conducted, must be performed according to International Conference on Harmonisation Good Clinical Practice (ICH GCP).